At a career fair, a hotel's talent coordinator met a promising front-desk applicant. She wants to get that person into the hiring system, attach them to the right opening, leave a note and label them, and she wants to confirm beforehand that her chat assistant has tools for such steps.

The Teamtailor plugin for Claude lists a set of tools for working with candidates. For the records themselves there are `create_candidate`, `get_candidate` and `list_candidates`. The tool `add_candidate_to_job` matches her step of attaching the person to the opening. Comments are covered by `add_candidate_comment` and `list_comments`, and tags by `add_tag`. Applications have their own pair, `get_application` and `list_applications`. By their names, `create_candidate`, `add_candidate_to_job`, `add_candidate_comment` and `add_tag` line up with the four steps she has in mind. The plugin works within the permissions of her existing Teamtailor user.